`unwrap()`, found at `client.beta.webhooks.unwrap()` in the Anthropic Python SDK, turns an incoming Claude Managed Agents webhook request into a parsed event. Before returning, it verifies the signature and rejects any payload more than about 5 minutes old. Other languages have a `beta.webhooks.unwrap` binding, which should be used in place of hand-written verification. The Flask call is:

```python
event = client.beta.webhooks.unwrap(
    request.get_data(as_text=True),
    headers=dict(request.headers),
)
```